Minutes after submitting 20,000 real estate listings for rewriting, a developer notices that his prompt template has the wrong agency name. The job is still running. He wants it stopped and removed so that nobody picks up the faulty output.

The job is a message batch on Claude's Message Batches API, which processes Messages API requests asynchronously. Removing a batch that is still in progress takes two steps in a fixed order. He cancels the batch first, and then he deletes it:

```
DELETE /v1/messages/batches/{batch_id}
```

Cancellation might not take immediate effect, so his cleanup script should check the batch's status between the two steps. Editing the template in place is not an option, since a submitted batch cannot be modified. He corrects the agency name and submits a new batch with the fixed requests.